A direct message (DM) with Claude Tag can be read only by the user who is in it. When Claude runs meeting-prep and weekly recap routines there, meaning recurring posts the user set up once, it sends nothing on the user's behalf. It changes the user's calendar only when the user asks it to.